# Decision guide: may the closing-checklist skill certify that a deal is ready to close?

The closing-checklist skill in Anthropic's claude-for-legal corporate-legal plugin places a consequential-action gate in front of one kind of output. The reason it gives is that certifying closing conditions as satisfied, or writing a closing memo that asserts this, has legal consequences: it is the signal that drives funds flow and post-closing obligations.

**Is the request for status tracking or a "what's blocking" report?** If so, the gate does not apply.

**Is it for a "ready to close / all CPs satisfied" certification or a closing memo?** (CPs are conditions precedent.) Claude is told to first read `## Who's using this` in `~/.claude/plugins/config/claude-for-legal/corporate-legal/CLAUDE.md`.

**Is the role Non-lawyer?** Then the skill has Claude ask whether an attorney has reviewed the matter. A final certification is not to be produced without an explicit yes.

**Is the answer no?** The user gets a brief to bring to an attorney, covering:

- every condition precedent with its status
- anything where evidence of completion is weak or missing
- waivers or side letters needed for items that won't close in time
- open questions, such as pending counterparty consents and any MAC (material adverse change) or bring-down risk
- questions to ask: whether this is ready to call closed, whether any conditions are being walked past that shouldn't be, and what needs to go on a schedule of exceptions

**Does the user have no attorney to ask?** The gate points to the professional regulator for a referral service. That means the state bar in the US, the SRA or Bar Standards Board in England & Wales, the Law Society in Scotland, Northern Ireland, Ireland, Canada or Australia, or the equivalent in the user's jurisdiction.